# The Financial Modeling Suite: a custom skill in the Claude cookbooks

Skills are organized packages of instructions, executable code and resources that Claude can discover and load for specific tasks. Anthropic's claude-cookbooks repository on GitHub includes a custom skill for finance called `creating-financial-models`, defined at `skills/custom_skills/creating-financial-models/SKILL.md` under the title "Financial Modeling Suite". It is meant for investment analysis, valuation and risk assessment, and it offers four techniques: discounted cash flow (DCF) analysis, sensitivity testing, Monte Carlo simulations and scenario planning.

Four families of model are supported. Corporate valuation covers mature companies with stable cash flows, growth companies with J-curve projections, and turnaround situations. Project finance covers infrastructure projects, real estate developments and energy projects. Mergers and acquisitions (M&A) analysis takes in acquisition valuations, synergy modeling and accretion/dilution analysis. The fourth family is LBO models, which deal with leveraged buyout analysis, debt capacity assessment and returns analysis using IRR (internal rate of return) and MOIC (multiple on invested capital).

Two scripts come with the skill. `dcf_model.py` is described as a complete DCF valuation engine, and `sensitivity_analysis.py` as a sensitivity testing framework.

The skill also states its own limits. It warns that models are only as good as their assumptions and that past performance doesn't guarantee future results. Market conditions can change rapidly, it notes, and regulatory and tax changes may affect the results. Interpreting the output calls for professional judgment, and the skill says plainly that it is "Not a substitute for professional financial advice".